Web search in Claude chats, the feature that lets Claude look up current information on the internet, is available with thirteen models:

- **Fable:** Fable 5.2, Fable 5.1, Fable 5
- **Opus:** Opus 5.5, Opus 5, Opus 4.8, Opus 4.7, Opus 4.6
- **Sonnet:** Sonnet 5.5, Sonnet 5, Sonnet 4.6
- **Haiku:** Haiku 5.5, Haiku 4.5

On a Team or Enterprise plan, choosing one of these models is not enough by itself, because an Owner or Primary Owner must first enable web search for the workspace.